Duplicating a Zoom Contact Center role is mapped to the same OAuth scope as creating one, and deleting a role's privileges shares its scope with deleting the role itself. That is how the Zoom plugin's granular scopes reference, in Anthropic's knowledge-work-plugins repository, lays out seven role endpoints over five scopes:

```
Create a role, Duplicate a role         contact_center:write:role:admin
Delete a role, Delete role privileges   contact_center:delete:role:admin
Get a role                              contact_center:read:role:admin
Update a role                           contact_center:update:role:admin
List roles                              contact_center:read:list_roles:admin
```